**Before and After Claude: A Comparison at Pulpit AI**

Pulpit AI is a tool that turns pastors' sermons into content. It first ran on a different large language model (LLM) and later moved to Claude, Anthropic's AI model, at the suggestion of its CTO, Andy Waters. Anthropic's case study of Pulpit AI describes the two periods as follows.

| Area | Earlier LLM | After moving to Claude |
|---|---|---|
| Theology | Struggled to parse complex theological ideas | Chosen, Waters said, for "its superior ability to parse theological ideas" |
| Tone | Often produced robotic-sounding content | Customers noticed, Waters said, that Claude sounds human and can adopt the "voice" of the preacher |
| Cost | The baseline | Operational costs 80% lower with Claude Sonnet |

The case study's overall judgment of the earlier model is that it did not fully meet the unique needs of faith-based content creation. Waters said that the company wanted theological content handled "without sounding robotic or obviously written by AI."

Changing models took little effort, in Waters's account: "Integrating Claude into our platform was quick, required minimal prompt engineering and had high-quality outputs." Prompt engineering is the work of writing and refining the instructions given to a model.

The cost figure comes from Founder and CEO Michael Whittle, who tied it to one model: "When we integrated Claude Sonnet into our platform, our costs went down 80% overnight." According to the case study, Pulpit AI maintained high-quality output while making that reduction.